Searching the create response of a Claude Managed Agents session for the events just passed in `initial_events` turns up nothing, because the API does not repeat them there. They were stored all the same, each with an ID assigned by the server. Getting those IDs takes a separate read of the session's events, using the new session's ID with `sessions.events.list(session.id)`.